Teams that want sandboxes on their own infrastructure use self-hosted sandboxes in Claude Managed Agents (beta). The other route is a cloud sandbox, tailored with preinstalled software through the `packages` field and with outbound access rules through the `networking` field. You request it when creating the environment, the sandbox configuration an agent runs in, by setting the type inside `config`, shown here in Python:

```python
config={
    "type": "cloud",
    "networking": {"type": "limited"},
}
```

The deciding entry is `"type": "cloud"`.